**`next_page` and pagination in Get Messages Usage Report**

`next_page` is the pagination cursor in a response from the Claude API's Get Messages Usage Report endpoint (`GET /v1/organizations/usage_report/messages`). When `has_more` is `true`, it holds an opaque string:

```json
"has_more": true,
"next_page": "page_MjAyNS0wNS0xNFQwMDowMDowMFo="
```

Passing that string as the `page` query parameter of the next request fetches the following page of time buckets. When `has_more` is false, `next_page` is `null`. The endpoint is in the legacy Usage and Cost API, and new integrations should use `GET /v1/organizations/analytics/usage`.